Take the prefix `https://mcp.example.com/tools` in a workload authorization grant configuration for self-hosted Claude Managed Agents. It matches `https://mcp.example.com/tools/search` but not `https://mcp.example.com/toolsets`, because matching works on whole path segments. A URL with another scheme, host or port doesn't match either. Dropping the path from the prefix would make it cover all paths. Such prefixes identify the MCP servers that an authorization server protects, and they go in the required `urls` field of its `agent_identity.wag.authorization_servers` entry.